The removal procedure for a Claude Enterprise MCP tunnel runs in a fixed order:

1. Remove the connectors.
2. Stop the tunnel stack.
3. Archive the tunnel.
4. Delete the stored credentials.

Each step has to be complete before the next one begins. An Owner (Owner or Primary Owner) handles the parts that happen in claude.ai, while the commands are run on every install of the stack.